An on-call engineer at a shipping-software firm is paged at night. The session browser she maintains still shows its table of desktop sessions, but clicking any row produces a 503 error. Her organization manages its own encryption key.

That combination points toward the key. When an organization's customer-managed encryption key cannot currently be used, the Compliance API does not serve transcript content for local sessions, the sessions that run on users' machines. Those requests return 503 Service Unavailable. Session metadata continues to be listed, which is why the table loads while the transcripts fail.

Her first check should be whether the customer-managed key is usable at the moment. In the browser's code, a healthy list response should not be taken as proof that transcript content is reachable. A 503 on a local transcript is better shown as "unavailable" than recorded as an empty session.